**Where the sort criteria for an ELA exit ticket go**

Criteria for sorting students' end-of-lesson responses appear in the lesson plan as a `cards` block, positioned after the exit ticket has been pulled in, as `example_lesson.json` demonstrates. The ticket itself is stored apart from those criteria and carries only a prompt for students plus, optionally, a collection note for the teacher:

```
{student: <prompt>, teacher?: <collection note>}
```

In the ELA mapping for `lesson.json` used by Anthropic's `k12-lesson-plan-creation` skill, that entry is named `shared.exit_ticket`.